Someone who wants Claude to help with invoice drafts, estimates, client lookup, expenses and billing reports can find a plugin covering those five areas in the Claude marketplace. That plugin is BillingMart, which is presented there as the BillingMart.com MCP Server and works against a user's own BillingMart workspace.